On his first week at an insurance firm that uses Claude Enterprise, a QA engineer named Rafael tried to link his repositories to Claude. The setup page wouldn't let him connect, and reloading changed nothing.

Rafael was on the page for Claude's GitHub integration, https://claude.ai/customize/connectors/integration-github. On Team and Enterprise plans, connecting a GitHub account is possible only while the organization has GitHub turned on. When that page doesn't open, or opens but doesn't allow a connection, the step to take is to ask someone who manages the organization's settings.

His message to the administrator names the exact place: please turn GitHub on in **Organization settings > Connectors**, at https://claude.ai/admin-settings/connectors. Once it's on, Rafael goes back to the integration's page and selects **Connect** or **Add**, whichever it shows for GitHub.